**Error: `fallback_credit_token: has already been redeemed; retry without it`**

This 400 `invalid_request_error` appears when a fallback credit token from a message thread is used again, because such a token works once.

```text
fallback_credit_token: has already been redeemed; retry without it
```

Fallback credit is a Claude Platform beta, enabled with `fallback-credit-2026-07-01`, that lets a refused request move to another model without paying twice to cache the conversation. As the message says, the next step is a retry that omits the token.